**What can still run after a compromised MCP tunnel's stack is stopped**

Stopping the stack of an archived MCP tunnel in Claude Enterprise does not clear everything away. Before deleting the stored credentials, the engineer deals with whatever the deployment tool left able to run.

| Deployed with | What remains | Action |
| --- | --- | --- |
| Docker Compose | The daily renewal | Remove it unless you reuse the directory |
| Argo CD | The Application, whose automated sync brings the Deployment back | Delete it if you don't reuse it |
| `kubectl apply` | The resources in this install's manifests | Delete them from the cluster |

Two of these rows depend on reuse, and the old tunnel's banner limits that choice. When the banner said "This is a beta tunnel," neither its Helm values nor its Docker Compose directory carries over.

On Docker Compose, the reason is the old `.env`, which can hold the old token or key. The replacement tunnel goes in a new directory, so the daily renewal of the old install is always removed in this case.

On Helm, the reason is compatibility. Chart 3 refuses the values and images of chart 2, the research preview's chart, so the replacement starts from a new `values.yaml`.

An Argo CD Application that you do reuse keeps its name. That is safe because its stack is stopped, and you enter the new tunnel's values in the Application itself.